A `file` block in the `anthropic_beta_skill` resource of the Anthropic Terraform provider describes one file of a Claude skill through three string attributes. `path` is required and gives the file's path in the skill, such as `"my-skill/SKILL.md"`. `content` holds the file's content as UTF-8 text, and `source` is the path of a file on disk to upload. Exactly one of `content` and `source` must be set.

```terraform
file {
  path    = "sql-style/conventions.md"
  content = "- lowercase keywords\n- one clause per line\n- prefer CTEs\n"
}
```